Diego's console bot compiles and starts without complaint, then waits forever. The handlers he wrote for sign-in and meeting events are never called.

The `zoom-meeting-sdk-windows` skill, in the partner-built Zoom plugin (GitHub repository anthropics/knowledge-work-plugins), addresses this symptom directly. According to the skill, Zoom Windows Meeting SDK callbacks, the methods the SDK calls in the application's code, do not fire without a Windows message loop. It marks the point as **CRITICAL** and remarks, "This was the hardest issue to diagnose!" It also calls a missing loop the #1 reason callbacks don't fire, and in its list of critical issues from real debugging it writes "Missing Windows message loop (99% of issues)".

Diego's next step is to check whether his program runs a Windows message loop and to follow `troubleshooting/windows-message-loop.md`, which the skill places fourth in its recommended order for newcomers.